Fewer "how do I" support tickets, skills passing between teams and new hires ramping up on encoded workflows are the signs Anthropic expects in months four through six of a Claude Cowork rollout. The work for that period has three parts: admins provision a plugin marketplace, lessons from the pilot become skills for the whole organization, and another wave of users is onboarded. This closing phase of the framework in "Deploying Claude across your organization" is called Scale.